Some code cannot be expressed safely in the target language, and a migration needs one visible way to handle it. Under the Claude Code Migration Kit's rules, only a single such outlet exists, and each use has to explain itself with a `// SAFETY: <why this is sound>` comment. As an illustration, `unsafe` may appear where the original was unsafe already, but quieting the borrow checker on safe logic is never a valid reason. The RULEBOOK.md template sets this out in Section 3, "The sanctioned escape hatch."